Reviewing an older codebase that connects Claude's Messages API to remote Model Context Protocol (MCP) servers means looking at the beta value it sends. If that value is `mcp-client-2025-04-04`, the code relies on a deprecated, earlier version of the feature. The feature in question is the MCP connector, which is in beta and whose listed beta header is `mcp-client-2026-11-21`.